**The three stages of the fraud-detection skill in Claude for Healthcare**

Anthropic's Claude for Healthcare plugin, in the GitHub repository anthropics/healthcare, includes a fraud-detection skill that processes claims held in a database file named `corpus.duckdb`. The work is split into three stages that run in order: Detect, Adjudicate and Synthesize. Their results become a dashboard, referral packets and xlsx files.

*Detect* is rule-based. Its 22 deterministic detectors, numbered D1–D22, make zero model calls. They cover the ground that rule engines cover: National Correct Coding Initiative (NCCI) PTP/MUE edits, OIG and state exclusions, impossible days, global-period unbundling, opt-out billing and TPL (third-party liability).

*Adjudicate* brings in a language model. Claude is used as a judge for each finding, and it works on four gray-area detectors: D2 unbundling, D4 medical-necessity, D7 outlier and D13 global-period. These raise questions that a rule engine cannot settle. The skill's README gives three examples: whether a modifier-59 pair was clinically distinct, whether case mix explains a utilization outlier, and whether a secondary diagnosis satisfies the LCD (local coverage determination).

*Synthesize* looks beyond the single finding. It writes provider narratives and produces novel leads that are adversarially verified. Cross-detector patterns, ownership rings and referral loops are the kinds of lead that the README names.

The plugin as a whole is labeled experimental. It is provided as-is for evaluation against test or sandbox systems, is not validated for clinical use, and should not drive patient-care or coverage decisions without qualified human review.